A charity's donor database accepts updates only when the fields match its schema. The volunteer building an assistant for it copied a pattern from an older project that both compelled a tool call and kept the arguments well-formed: `strict: true` on each tool, plus `tool_choice` `{"type": "any"}`. On Claude Mythos 5.2 the request returns a 400.

That pairing applies only to Claude API models that support forced tool use, such as Claude Opus 5 and Claude Fable 5. The rejected half is `any`. On Claude Mythos 5.2, and on Claude Mythos 5.1, Fable 5.1/5.2, Opus 5.5/5.6 and Sonnet 5.5/5.6, keep `strict: true` on the tool and change the choice:

```json
"tool_choice": {"type": "auto"}
```

Arguments remain schema-valid when `stop_reason` is `tool_use`. The call itself is no longer guaranteed, so the prompt should name the tool and the code should retry when none was called.